**Am I right that the legal-clinic `research-start` skill withholds finished research partly for teaching reasons, and not only for ethical ones?**

Yes, that matches how the skill describes itself. In the legal-clinic plugin from Anthropic's anthropics/claude-for-legal repository, `research-start` carries the title "Roadmap, Not Research," and it gives law clinic students unverified leads instead of completed work. About that choice it says, "This is a pedagogical safeguard, not just an ethical one." Its explanation is that students still learn to research, and that they just start from a better place. The statutes, case law areas and search terms it offers are all leads the student has to run down.